Status `200` or `202` on a `request completed` line is what the new proxy's log must show before the original Compose project of a Claude Enterprise MCP tunnel is stopped. To get that line, send tool calls from Claude repeatedly and check the log with this command, where `NEW` names the second project:

```bash
docker compose -p "${NEW:?}" logs mcp-proxy
```

One failed call means that you don't continue. This check is "Test the new project", the fourth step of applying a change with no gap on Docker Compose.